The internal platform group at a manufacturer bills other departments 20% above provider cost to cover running the shared Claude apps gateway. Its manager had been adding the surcharge manually after exporting usage.

The gateway can meter at that chargeback rate itself. Setting `multiplier` in the `pricing` block of `gateway.yaml` above 1, up to 10, marks prices up:

```yaml
pricing:
  multiplier: 1.2
```

With this value the spend meter counts every request at 120% of the price. A markup requires Claude Code v2.1.271 or later on every gateway replica, so all replicas should be upgraded first.

She should warn departments about one side effect. When the file has an `admin:` block, which enables spend limits, the markup applies to those limits too, and developers reach their caps sooner.